**Claude Code: prompting for tests on existing code**

Claude Code, Anthropic's coding agent, can add tests when a source file lacks coverage or needs more edge-case tests that follow the project's test conventions. The prompt points it at two things, the file to be tested and a directory of existing tests to imitate:

```
> add tests for @src/billing/invoice.ts — cover the edge cases around partial refunds. match the style of the existing tests in tests/billing/
```

This example also names the edge cases to cover, which are partial refunds.